`ProcessingStatus` is the field on a Claude Message Batch object that reports where the batch, an asynchronous set of Messages API requests, stands. On the object returned by a successful `client.Messages.Batches.Cancel` call in the Claude Go SDK, the field holds `"canceling"`. The past-tense spelling `"canceled"` is not what appears there.

```go
canceled, err := client.Messages.Batches.Cancel(ctx, batch.ID, anthropic.MessageBatchCancelParams{})
if err != nil {
    log.Fatal(err)
}
fmt.Println(canceled.ProcessingStatus) // "canceling"
```